The fingerprint `31DD DE24 DDFA B679 F42D 7BD2 BAA9 29FF 1A7E CACE` is the value a Linux user compares against when confirming a key before trusting it. Running `gpg --show-keys /usr/share/keyrings/claude-desktop-archive-keyring.asc` prints the details of the key file, and the user confirms that the output agrees with that fingerprint. The key in question is the signing key for Claude Desktop on Linux (beta), and checking it is an optional step rather than a required part of installation.